**Retrieving what a Managed Agents agent produced**

Suppose an agent in a Managed Agents session builds a chart and the developer wants a copy of it. The Files API provides the download, and the location where the agent saves the chart is what matters. Uploaded inputs sit in a read-only mount under `/mnt/session/uploads`, while the path whose files are available for download is `/mnt/session/outputs/`.